**Q: A labmate told me Claude Science is being shut down and our projects will be wiped. Is that true?**

Your labmate is mistaken on both points. Anthropic says Claude Science isn't going away: it is moving from the standalone Claude Science desktop app into Claude. The thing that ends is access to the standalone app, on December 16, or on January 8 for Enterprise. Your projects won't be deleted when that happens. They also won't appear in Claude automatically, because projects don't move unless you take action to bring them over yourself.